**"Upload a plugin": creating a manual marketplace**

"Upload a plugin" is the option that starts a manual plugin marketplace in a Claude Team or Enterprise organization. Click "Add" and select it. During first-time setup, "Upload to a new marketplace" is selected automatically, and "Add to an existing marketplace" becomes a choice on later uploads. Enter a marketplace name, then drag files in or pick one through the upload prompt, repeating for each plugin. Every file has to be a valid .zip under 200 MB. Clicking "Upload" adds the plugins.